**Q: Does Zoom publish an OpenAPI spec I can generate a client from?**

Yes, but both official specs are deprecated. The OpenAPI reference in the rest-api skill of the partner-built Zoom plugin, kept in the GitHub repository anthropics/knowledge-work-plugins, explains that Zoom provides OpenAPI specifications for two purposes: API client generation and tooling integration. An OpenAPI specification is a machine-readable description of an API's endpoints that generators can turn into client code. Zoom has two official ones, one for the current Zoom API v2 and one for the legacy Zoom API v1, and the Zoom plugin's reference marks each of them as deprecated. A client can still be generated from them, but it will be built from specs that carry that deprecated status.